**How to attach a Claude Tag Bundle to Slack, check it, and detach it**

These steps use Anthropic's beta Claude Tag API. A Bundle holds Plugins, repositories, credentials and domains, and a Bundle Target is the record of its attachment to one Slack channel or Slack workspace.

1. **Choose the destination.** Pick a single channel, or pick a workspace if the Bundle should be usable in the workspace and all of its channels. Confirm that the channel or workspace is set up, since attaching will never set a channel up. Group direct messages cannot take a Bundle, and the request returns 400.

2. **Call Attach Bundle.** If the Bundle is already attached to that channel or workspace, the response is the existing Bundle Target.

```
POST /v1/organizations/claude_tag/bundles/{bundle_id}/targets
```

3. **Review the attachments with List Bundle Targets.** The most recent attachment by `created_at` comes first. Expect to see only channels and workspaces that your organization owns, because an attachment to anything else has no Bundle Target.

```
GET /v1/organizations/claude_tag/bundles/{bundle_id}/targets
```

4. **Read one attachment with Get Bundle Target.** Pair the `target_id` with the right `bundle_id`. An identifier that belongs to another Bundle's Bundle Target yields 404.

```
GET /v1/organizations/claude_tag/bundles/{bundle_id}/targets/{target_id}
```

5. **Remove it with Detach Bundle.** This detaches the Bundle from the channel or workspace. Afterward, Get Bundle Target answers 404 for that target, and so does a second detach.

```
DELETE /v1/organizations/claude_tag/bundles/{bundle_id}/targets/{target_id}
```